`HTTPS_PROXY` and `NO_PROXY` govern part of the traffic of Claude Code's self-hosted Agent Proxy. The proxy's own HTTPS calls follow them when they go to the Anthropic API, to AWS, or to Google Cloud for its cloud identity and Secret Manager. GitHub traffic that the proxy relays follows them too. The variables don't cover everything: other forwarded traffic, including Anthropic API calls from runners and sessions, and OAuth 2.0 token requests connect directly.